A lead reviewer at a fast-growing software company has a queue of changes that she cannot finish reading. Her developers use coding agents, and the amount of submitted code keeps climbing. She wants to know how a large organization coped with the same surge.

Anthropic's customer story on Capitec, one of South Africa's largest banks by client volume, describes one answer. According to the story, Capitec's commit and pull request volume has grown roughly tenfold. Because of that growth, the bank put Claude in front of its human reviewers. Claude screens every code commit before a human reviews it, and it sends at least half back for falling short of the bank's standards. The story says the screening happens before a senior engineer sees the commit, so the first check against the quality bar falls to Claude and the human review comes second.